**Cache-read share: the median and the upper quartile**

Cache-read share measures how much of a workload's input comes from the prompt cache, out of all input tokens. Anthropic computed it for agent loops on the first-party Claude API over the 14 days ending August 23, 2026, counting only the direct API product and leaving out Anthropic-internal organizations. The unit was the organization-day, meaning one organization's usage on one day. The median came to 84.2% and the upper quartile to 91.7%. Among organization-days labeled as coding, about 72% read 80% or more of their input from the cache.